At a regional bus operator, a developer connecting the Azure subscription behind an internal timetable assistant is about to forward the whole setup to the subscription's owner. That owner has no directory role.

The Azure verification setup in Anthropic's Verification Portal is split by role:

1. The first command goes to someone with a Microsoft Entra role such as Cloud Application Administrator.
2. A subscription owner runs the second command.

So the developer sends the first command to the colleague who holds the Entra role and the second to the subscription owner. Along with the commands, she sends the directory (tenant) ID, the same one entered in the portal with the subscription ID. Both commands must be run exactly as shown. The setup gives Anthropic the Reader role on the subscription, which can view resources, settings and some data such as logs.